An engineering firm copies files that Claude generated in staff chats into its project folders through the Compliance API. Reviewing November's logs, a developer found download calls that had failed with this 400 error:

```
Invalid claude_gen_file_id format
```

He started rewriting the IDs, which is unnecessary. The December 28, 2026 release notes explained that until December 11, 2026, a bug made the generated-file download and metadata endpoints reject IDs that start with `claude_file_`, so an export could miss files. Those endpoints now accept every ID in a chat message's `generated_files` array, and integrations that send these IDs to the file endpoints don't need to change.

Recovery depends on what he kept. If the logs hold the rejected IDs, he retries them. If they don't, he exports the chats again and downloads whichever files are missing.